Selecting Send on an email or meeting invite triggers no check from Claude: nothing is held back and no warning appears from the add-in. The reason is that Outlook's Smart Alerts are not used by Claude for Outlook. A review is still possible, but it has to be requested. While the draft is unsent, the user asks Claude to look it over and selects Send afterward.